After a shorter prompt and a lower effort level, a Claude API application may see its typical task and its 90th percentile improve while the rare, very slow tasks still have no ceiling. Changing models or turning thinking off won't supply that ceiling either. The next step is to learn what makes those tasks slow, since the answer decides which remedy fits. The remedies for this 99th-percentile tail are limits, retries and hedges.